Why did one debate-practice session get stuck on the backup model while another recovered right away? Both used message threads (beta header `message-threads-2026-08-12`) with `fallbacks` on the Claude API, and sticky routing can explain the difference.

Sticky routing starts when a create request, or a request without `thread`, falls back. For about an hour, it might send later create requests for the same conversation that include `fallbacks` directly to the fallback model, without trying the requested model. The API stores none of those turns, and each answered one restarts the hour.

A continue request neither starts this routing nor uses it, so a session whose only fallback happened on a continue request hasn't triggered it. Creating a thread on the fallback model without `fallbacks` gets the conversation stored at once. Organizations or workspaces that use zero data retention or customer-managed encryption keys are exempt from sticky routing.